Having a personal plugin on hand in chats, in Cowork, and in Claude Code follows from where the plugin is kept. It sits on the user's account, tied to the organization in which it was created, and Claude Code picks it up as a synced plugin. This applies to plugins produced through **Create with Claude**, the option in claude.ai and the Claude desktop app that has Claude assemble skills, commands, and connectors from a description.